**`org_external_storage_created` and `provider_config`**

The activity type `org_external_storage_created`, returned by the Claude Compliance API at `GET /v1/compliance/activities`, means that an organization registered a storage bucket it owns as External Storage. The `provider_config` field describes the bucket's cloud provider and its settings there. It takes one of two forms: an `Aws` object when the bucket is an Amazon S3 bucket, or a `Gcp` object when it is a Google Cloud Storage bucket.